**Timeline of one missing authority in a brief-section-drafter run**

This sequence follows a single legal proposition through the brief-section-drafter skill, part of the litigation-legal plugin in Anthropic's claude-for-legal repository.

**Stage 1: the query.** The draft needs a case to support the proposition, so Claude searches the configured legal research tool, which may be Westlaw, CourtListener, Trellis, Descrybe or a firm platform. Few or no results come back.

**Stage 2: the stop.** Under the rule titled "No silent supplement," Claude is to report what turned up and go no further. It may not draw on web search or model knowledge unasked, because accepting lower-confidence sources is a partner's decision rather than the skill's.

**Stage 3: the choice.** Claude states the result count and the tool used, then lists four paths. The user can have the query broadened, switch research tools, or authorize a web search, whose results are tagged `[web search — verify]` and should be checked against a primary source before reliance. The fourth path leaves the `[CITE NEEDED]` marker, which signals an unpinned cite, and stops.

**Stage 4: the output.** The section is delivered in house style with markers inline. Drafting Notes for the reviewing attorney precede it and stay out of the brief. Under a role-dependent work-product header, they give the theory tie-in, the authorities relied on (all needing Shepardizing), the number of record cites to verify, open questions for the partner, and length against the house norm.

**Stage 5: the cite check.** The notes caution that the citations are AI-generated and unverified against a primary source, and that fabricated or misquoted citations in filed briefs have led to Rule 11 sanctions. Every case, statute and regulation is to be run through Westlaw, CourtListener or the firm's platform for accuracy, good-law status and subsequent history.